The `Auth_` codes of `ZoomVideoSDKErrors` are the authentication errors of the Zoom Video SDK for Windows, and they occupy the 1000+ range. There are five, numbered 1001 through 1005. Two concern the key or secret, one for an empty value and one for a wrong value. The Windows API reference in the partner-built Zoom plugin (anthropics/knowledge-work-plugins) groups them as follows.

```cpp
// Auth errors (1000+)
ZoomVideoSDKErrors_Auth_Error = 1001,
ZoomVideoSDKErrors_Auth_Empty_Key_or_Secret = 1002,
ZoomVideoSDKErrors_Auth_Wrong_Key_or_Secret = 1003,
ZoomVideoSDKErrors_Auth_DoesNot_Support_SDK = 1004,
ZoomVideoSDKErrors_Auth_Disable_SDK = 1005,
```